Sixty seconds is the install time promised to new users of Anthropic's legal plugins, and the file that walks them through it is `QUICKSTART.md`. Anyone planning to use the plugins in Cowork needs two things beforehand: Claude Desktop installed, and access to Claude Cowork. Readers who want complete documentation rather than the fast path turn to the README of Claude for Legal, which serves as the full reference.